**Q: A Cowork notification for one of my MCP tools has no Allow button, and my scheduled task finished without calling that tool. Is this a bug?**

That behavior matches a deliberate change. An MCP server can mark a tool as needing a person, and Claude Desktop v3.6556.1 (2026-10-22) changed Cowork so that such tools ask only on the in-app card.

Both things you noticed follow from that. Notifications for these tools have no Allow button, so you answer the request on the card inside the app. Scheduled tasks go on without those calls. If a scheduled task depends on a tool that its server marks as needing a person, expect the task to continue without that tool's call.